**Two steps for handling a billing refusal in SDK code**

Handling a refused linked billing request with the Anthropic SDK takes a catch and a read. The catch targets the error class for the HTTP status, and the read pulls out the specific code. Streaming code needs extra care in this Claude Platform OAuth beta feature, as one code, `linked_organization_billing_unavailable`, may show up within the streamed reply as well. PHP reads the code with `getErrorCode()`, Java with `errorCode()`, Go with `ErrorCode()`, C# with `ErrorCode` and TypeScript with `errorCode`. The base name of the accessor is `error_code`.